`report-pack`, a skill in Anthropic's Small Business plugin, puts no approval gate between its first step, which runs `report-builder` to produce the report pack, and its second step, which runs `business-pulse` for a context snapshot. Both steps are read-only. Nothing is sent, posted or written to a ledger, so the owner has nothing to approve between them.